# Worked example: one company, two Compliance API setups

Suppose a company runs a Claude Platform on AWS organization and, separately, a standalone Claude Console organization on the Claude API with no parent. An engineer wants the Compliance API Activity Feed from both.

**The standalone organization.** Self-service access covers Claude Enterprise organizations and eligible standalone Console organizations, and this one is eligible. The setup role depends on where the work happens: organization admin in Claude Console, primary owner or organization owner in claude.ai, and parent organization owner at admin.claude.com. The work here is in the Console, so an organization admin visits `platform.claude.com/data-controls/compliance` and enables the **Compliance API** toggle. It takes effect at once. The admin then creates a new Admin API key, which gives the engineer access to the Activity Feed.

**The AWS organization.** The engineer prefers not to use the Console, so she calls Update Compliance Settings with AWS credentials. Her IAM principal must be allowed this action on this resource:

```
Action:   UpdateComplianceSettings
Resource: "*"
```

A colleague with the Admin role could have turned on the **Compliance API** toggle on the Console Compliance page, but the same IAM action would be needed on that route.

For reading, the AWS side involves no Admin API key and no Compliance Access Key. Requests use AWS credentials, and the principal that sends them needs the `ListComplianceActivities` IAM action.